Customers of a furniture retailer type freely into a support chat, and the agent behind it consults a shared returns policy and product lookup. The developer worries that a crafted message could get the agent to rewrite the policy for everyone.

In Claude Managed Agents, such reference material can sit in a memory store (beta), a persistent set of text documents attached to a session. The default access is `read_write`, which leaves room for a prompt injection to plant content that later sessions trust. Use `read_only` for reference material, shared lookups and any store the agent does not need to change; that mount rejects writes at the filesystem level. In Python:

```python
session = client.beta.sessions.create(
    agent=agent.id,
    environment_id=environment.id,
    resources=[
        {"type": "memory_store", "memory_store_id": store.id, "access": "read_only"}
    ],
)
```